Vague errors are slowing down the maker of a comic book cataloging agent. Some rejections say exactly what was refused, such as changing a memory, while others say little. All come from Claude API calls made by code in a `limited` cloud sandbox on Claude Managed Agents (beta, header `managed-agents-2026-04-01`).

The vague ones are the general messages for restricted calls that have no specific wording. Calls restricted with status 400 get a message starting `Requests sent from a sandbox with restricted network access are not allowed to use this endpoint.` Calls restricted with status 403 get `Access restricted by network policy. Contact IT Administrator.` Each means the call should be moved out of the sandbox. Adding hostnames to `allowed_hosts` fixes neither, and `unrestricted` networking should not be used as a workaround.